Starting an agent with a small output cap and retrying whatever gets cut off may look thrifty, but on the Claude API it seldom pays. Two outcomes are possible, and both are poor: repeat the attempt under the same limit and it most likely fails again, or repeat it under a larger limit and pay for the discarded attempt on top of the new one. The limit involved is `max_tokens`, which caps one response and is invisible to the model.